**I've built Zoom integrations for years, and my assumption is that a prompt asking for both an embedded meeting and REST calls stays on the SDK path in the Zoom plugin's router. Correct?**

Yes. When a query mixes SDK and REST intent, the `zoom-general` router in the partner-built Zoom plugin (anthropics/knowledge-work-plugins) keeps the SDK skill primary and emits the warning "mixed SDK + REST intent; keep SDK as primary and use REST only for resource workflows". In the routing reference's TypeScript example, the check fires when the REST API signal appears together with a meeting-embed or custom-video signal, where `s` holds the signals detected in the query:

```ts
if (s.restApi && (s.meetingEmbed || s.customVideo)) {
  warnings.push('mixed SDK + REST intent; keep SDK as primary and use REST only for resource workflows');
}
```